**Controlling multi-agent workflows in Claude Code 2.1.33**

Limiting which sub-agents can be spawned became possible in Claude Code 2.1.33. The restriction is declared in the "tools" frontmatter of an agent, using the syntax `Task(agent_type)`. Multi-agent workflows also gained two new hook events in that version, which are named `TeammateIdle` and `TaskCompleted`.